SEP-991, the Model Context Protocol (MCP) proposal created 2025-07-07, made a two-part specification change. It added Client ID Metadata Documents (an HTTPS URL as client identifier, pointing to JSON metadata) as a SHOULD, and it changed Dynamic Client Registration (DCR) to a MAY. The authors considered Client ID Metadata Documents a better default when client and server have no prior relationship. SEP-991 is a historical record, so the current MCP specification is the place to confirm requirement levels.